The inventory app that Hana inherited at a furniture wholesaler pulls in many outside libraries that she never chose. She would like a check for known security flaws that covers those borrowed packages as well as the code her predecessor wrote.

DeepSource Corp's Autofix Bot plugin addresses both parts. According to its listing in the Claude marketplace, Autofix Bot "Combines 5,000+ static analyzers to scan your code and dependencies for CVEs." Static analyzers are tools that examine code without running it, dependencies are the outside libraries a project relies on, and CVEs are publicly cataloged security vulnerabilities. For Hana, the important words are "code and dependencies", because the described scan reaches the libraries as well as the app's own files. The figure of 5,000+ analyzers is the listing's claim, and it appears at claude.com/marketplace/plugins/autofix-bot.